**Old thinking blocks are free to resend, right? I figured Claude ignores them after the turn ends.**

On Claude models with preserved thinking, such as Claude Opus 5.5 and Claude Sonnet 5.6, neither half holds. When your code returns thinking blocks from earlier turns, Claude can build on the reasoning inside them. Preserved thinking is the mechanism that determines which of those returned blocks the model can use. Every block that qualifies remains in the context, and you pay for it as input. To keep the blocks usable, store each assistant turn as the Claude API returned it and send it back exactly that way, with no edits.